First the Messages API, next the Claude Agent SDK, last Claude Managed Agents: that is the order of the three Claude build paths when they are ranked from most developer control to most work offloaded to Anthropic. In first position, the developer writes the agent loop and runs their own tools and infrastructure. In second, the agent loop and tool execution come from the SDK, inside a process the developer operates. In third, Anthropic hosts the agent loop, tool execution, and runtime.